**Q: A vendor sent me the address of their MCP server. What do I click in Claude to add it?**

You add it as a Custom Connector, which is how Claude links to remote (internet-hosted) MCP, or Model Context Protocol, servers. In Claude Desktop or Claude in the browser:

1. Open Settings and click "Connectors" in the sidebar.
2. Click the "Add" button at the top-right of the window.
3. Select "Add custom connector" from the dropdown.
4. Enter the server URL in the dialog that appears.
5. Click "Add".

Most remote servers then require authentication, so follow the prompts. Verify the server's authenticity before connecting, and review the permissions it requests.